# How to log compaction and notification events with the Python Agent SDK

This recipe registers two hook callbacks, which are async functions that the Python Agent SDK (`claude-agent-sdk`) calls when an event fires.

**1. Read the compaction input.** A `PreCompact` hook receives a `PreCompactHookInput`. Its `trigger` field records what set off the compaction and is either `"manual"` or `"auto"`. Its `custom_instructions` field holds custom instructions for the compaction and is typed `str | None`, so the value may be `None`.

**2. Read the notification input.** A `Notification` hook receives a `NotificationHookInput`. The strings `message` (the content) and `notification_type` are always there. The `title` string is optional, so fetch it with `.get()`.

**3. Register both.**

```python
from claude_agent_sdk import ClaudeAgentOptions, HookMatcher


async def on_compact(input_data, tool_use_id, context):
    notes = input_data["custom_instructions"] or "(none)"
    print(f"Compaction trigger={input_data['trigger']} instructions={notes}")
    return {}


async def on_notification(input_data, tool_use_id, context):
    title = input_data.get("title", "untitled")
    print(f"[{input_data['notification_type']}] {title}: {input_data['message']}")
    return {}


options = ClaudeAgentOptions(
    hooks={
        "PreCompact": [HookMatcher(hooks=[on_compact])],
        "Notification": [HookMatcher(hooks=[on_notification])],
    }
)
```

**4. Return context if you need to.** Both callbacks above return an empty dictionary. The notification hook could instead return event-specific output, and `NotificationHookSpecificOutput` offers a single optional field for it, the string `additionalContext`:

```python
return {
    "hookSpecificOutput": {
        "hookEventName": "Notification",
        "additionalContext": "This notification was written to the app log.",
    }
}
```

That two-key shape is shared by the output types for `PostToolUseFailure`, `SubagentStart`, `Stop` and `SubagentStop`, with `hookEventName` changed to match the event.